"The edge network only ever sees ciphertext, so a breach there can't hurt us." A developer at an esports organization writes that line in a design review for connecting Claude to the team's scrim-scheduling tools. A reviewer asks whether it holds.

It overstates what an MCP tunnel in Claude Enterprise provides. The TLS session between Anthropic and your proxy protects that hop against a content delivery network (CDN) that only forwards or logs traffic.

A compromised CDN has other options. It can steal both tunnel credentials, the connect token and the setup token, in transit, or steal an Owner's claude.ai session, which can create both. The TLS session doesn't stop it from then adding its own certificate authority (CA) and receiving your requests. The review should list a passive CDN as covered on that hop and a compromised CDN as a remaining threat.